An empty string, a string holding a carriage return (`\r`), a line feed (`\n`) or another control character, and a string that fails the `1*tchar` field-name token syntax of RFC 9110 Section 5.1 are all forbidden in one place in an MCP tool's `inputSchema`. That place is the value of `x-mcp-header`, the annotation whose text becomes the name portion of an `Mcp-Param-{name}` header on Streamable HTTP. These restrictions belong to SEP-2243, a Final Model Context Protocol proposal created 2026-02-04 that does not reflect later protocol changes.